Marcus owns a small print shop and has stopped trusting invoice due dates, since some clients always pay a week or two after them. He wants a forecast built on when money actually tends to arrive.

In Anthropic's Small Business plugin, Step 3 of the cash-flow-snapshot skill produces adjusted inflow dates, as its worked example shows. Each invoice's expected receipt date is its due date plus that customer's historical mean payment lag, the average number of days the customer has paid late.

With the example's sample data, Acme Corp's USD 8,400 invoice is due Apr 10 and carries an 18-day mean lag, so it moves to Apr 28. BlueSky LLC's Apr 22 invoice plus 7 days becomes Apr 29, and Crestwood Inc's May 5 invoice plus 12 days becomes May 17.